# Self-test: predict what the orchestration mode agent does

Background: Anthropic's Python example for the Claude API defines `ModeAgent`, a loop around `claude-opus-5-6` with two tools, bash and Workflow. Workflow runs subtasks as parallel subagents. Orchestration mode, toggled by mid-conversation system messages on models and platforms that support them, gives standing permission to use Workflow.

**1. You want a repository checked for flaky tests. Where and how do you start?**

From the repository root, because the launch directory is where the agents work:

```bash
python orchestration_mode.py "Review this repository for flaky tests and propose fixes."
```

Bash is unsandboxed, so do this only where you accept exposing the directory and environment.

**2. That prompt never mentions subagents. Is Workflow called?**

Expect so. With the mode on, `claude-opus-5-6` should scout using a few bash commands, dispatch Workflow unprompted, then synthesize the reports into its final answer.

**3. With the mode still on, you type "thanks, got it". How many subagents start?**

Expect none. The mode reminder tells the model to keep trivial and conversational requests solo.

**4. Which turn below has the mode on?**

```python
agent = ModeAgent(MODEL)
print(agent.turn(task))
agent.set_mode(False)
print(agent.turn("Briefly summarize what you found above, no fan-out needed."))
```

The first only. This is the example's own entry point: the task runs orchestrated, `set_mode(False)` flips the switch between turns, and the summary runs with the mode off.

**5. True or false: moving to production means redesigning the mode reminders.**

False. The reminders, the standing consent written in the tool description, journaling and the verification wave (a second round of subagents that try to refute the results) all transfer unchanged. The execution substrate around them is what gets more robust.